**Fixing a wrong memory written by a self-hosted agent**

When an agent in a self-hosted sandbox saves something incorrect to memory, the ways to handle it match those of a cloud session in Claude Managed Agents: the Console can view and edit the memory, and memory versions and redaction work as usual. Running tools on your own infrastructure doesn't move ownership of the data. The sandbox holds local files that the SDK worker (`EnvironmentWorker`, Python, TypeScript or Go) keeps in sync, while the authoritative copy remains the memory store that Anthropic holds.